Store operators who need help with marketing campaigns, pricing and promotions, catalog and listings, inventory and operations, or performance insights are served by one agent with a skill for each of those five areas. A backend interface of its own connects it to the store's campaign, pricing, inventory, catalog, and analytics systems. It is the merchant agent of the open-source Claude for commerce blueprint.